# Migration guide: updating error handling when Claude traffic moves to a cloud platform

A team that moves from the first-party Claude API to Claude Platform on AWS or to Claude Models on Google Cloud (Anthropic managed) should revise what its handlers say about 401, 402 and 403.

**Step 1: widen the 401 advice.** "Your API key is malformed, revoked or expired" describes the usual `authentication_error`. For Claude Platform on AWS, add that AWS credentials or the SigV4 signature may be wrong. For the Anthropic-managed Google Cloud offering, add Google Cloud credentials.

**Step 2: repoint the 402 link.** A `billing_error` concerns billing or payment information. The default destination is the Claude Console. Customers of Claude Platform on AWS should be sent to AWS Marketplace to check payment details.

**Step 3: keep the base meaning of 403.** A `permission_error` says that the API key may not use the resource it asked for, and the Claude Console holds the organization access and workspace settings to review. If your developers use Claude Code or the Claude Agent SDK, keep a note that continuing a conversation from another organization can also end in a 403.

**Step 4: add the Google Cloud checks for 403.** On Claude Models on Google Cloud (Anthropic managed), Google Cloud examines each request before it forwards anything to Anthropic. Work through three items:

- Confirm that the project has `claude.googleapis.com` enabled.
- Confirm that the caller's IAM role permits the request.
- Look for the text `Permission 'UNKNOWN' denied`. It means that Google Cloud doesn't offer the route being called, so examine the request's path. Granting IAM roles won't change the result.

**Step 5: record the platform.** Store the platform name with each logged failure, so that whoever reads a 401, 402 or 403 knows which list applies.